**A colleague pasted me a session ID and said the agent seems stuck. What can I do with it from my terminal?**

Attach to it with the `ant` CLI:

```sh
ant beta:sessions connect sesn_011CZkZAtmR3yMPDzynEDxu7
```

Substitute your colleague's ID. The command loads the transcript of that existing Managed Agents session and then follows it live. You aren't limited to watching. You can send the agent a message, interrupt it, or allow or deny a tool call that is waiting for approval, and a pending approval is worth looking for in a session that appears stuck.

One exception applies: when the session is `terminated` or archived, the connection is read-only, so you can read the transcript but not step in. The terminal view needs an interactive terminal.